**Q: A coworker sent me something about an "enterprise-devops" plugin in Anthropic's claude-plugins-official repo. That's a real DevOps plugin I can install for Claude Code, isn't it?**

No, enterprise-devops is a made-up sample. It appears in the "Advanced Plugin Example," the file `examples/advanced-plugin.md` belonging to the plugin-structure skill of the plugin-dev plugin in Anthropic's GitHub repository anthropics/claude-plugins-official. The document describes it as "A complex, enterprise-grade plugin with MCP integration and advanced organization." Its job is to show how a large Claude Code plugin can be laid out: a directory tree, a `plugin.json` manifest, an `.mcp.json` file that configures MCP servers, and sample component files. The author details and URLs in its manifest, such as `devops-platform@company.com`, are placeholders.